# Exercise: read an event trace from an async tools session

A Claude Managed Agents session (beta, header `managed-agents-2026-04-01`) has async tools on, so the agent can continue while tool calls are open. `E1` and `E2` are the IDs of two calls' events. The trace shows one possible order of events, and other orders are also correct.

```text
1  agent.custom_tool_use      E1, export_report
2  agent.custom_tool_use      E2, resize_images
3  session.status_idle        requires_action, event_ids: [E1, E2]
4  session.status_running
5  user.custom_tool_result    E1
6  user.custom_tool_result    E2
```

The client sent its result for `E1` after line 3. It's still running `E2` and has sent nothing for it.

**Questions**

a. Is line 4 an error, given that `E2` had no answer?
b. Does runtime accrue between lines 3 and 4?
c. Which call does line 5 belong to?
d. Who wrote lines 5 and 6?
e. Could the client have sent a message at line 3?

**Answers**

a. No. A thread can go `running` after only some of the answers, or with no input from the client at all.

b. No. Both calls wait on the client, nothing else runs, and the session is idle. Runtime accrues from line 4 on, including any time spent only waiting for a script or for a call that the server runs.

c. `E1`, which only the ID shows. Other events separate the call from its result.

d. Line 6 isn't the client's, because it appeared before the client sent a result. Line 5 appeared after the client sent one, so the call ID doesn't reveal its writer. Neither call gets a second result event on this thread's stream.

e. Yes. Messages don't have to wait at `requires_action`.